A freelance developer named Tomasz gets a message from a tutoring company: the lesson app he built, which runs Zoom calls inside an Electron window, misbehaves after a fresh build, though nobody touched the meeting code. He needs a list of what else could have changed. The Version Drift page in the Electron Meeting SDK skill of the partner-built Zoom plugin (repository anthropics/knowledge-work-plugins) supplies one. It says these integrations are sensitive to dependency drift and names four drift vectors, meaning routes by which dependencies shift: Electron runtime upgrades, Node ABI changes, native addon compiler toolchain changes, and Meeting SDK wrapper package updates. Tomasz can compare the last working build with the new one on each of the four: the Electron version, the Node ABI, the toolchain that compiled the native addon, and the wrapper package version.